The Batch API lowers the cost of Claude API tasks that are not time-sensitive, which makes it one of the standard cost optimization strategies. Its discount has a boundary: Claude Managed Agents sessions never receive it. Those sessions are stateful and interactive, and Managed Agents offers no batch mode through which the discount could be earned.